**Was Claude Tag Carvana's first attempt at putting AI in Slack?**

It was the third. Anthropic's case study says Carvana built two Slack-based AI bots internally before adopting Claude Tag, because it wanted AI inside Slack where entire teams could watch it work and jump in. The first version was a homegrown agent loop: an API call wired to a few tools, sometimes looping back for a second pass. The second, which came about a year before the case study, was the Claude Agent SDK wrapped in a Slack app. Both shipped and both did the job, according to the case study.